**Code Review: Tool Definitions for a Support Ticket Agent (Anthropic Python SDK)**

This change starts a customer service agent modeled on the Claude Cookbook's November 24, 2025 context compaction recipe. The submitted code:

```python
import anthropic

client = anthropic.Anthropic()

def get_next_ticket() -> dict:
    ...

tools = [get_next_ticket]
```

**Comment 1: add the decorator.** The recipe uses `beta_tool` to make a Python function accessible to Claude as a tool. Import it from `anthropic` and put `@beta_tool` above the function.

**Comment 2: write a docstring.** The decorator builds the tool metadata that Claude receives from the function's arguments and its docstring. This function has no docstring to extract.

**Comment 3: load the key.** The project's `.env` file should contain `ANTHROPIC_API_KEY=your_key_here`, and `load_dotenv()` should read it. Install both packages with `%pip install -qU anthropic python-dotenv`.

**Comment 4: finish the list.** A plain list is the right shape, but the ticket workflow uses seven tools. After fetching a ticket, the agent classifies it, searches the knowledge base, sets a priority, routes it, drafts a response and marks it complete.

The revised version:

```python
import anthropic
from anthropic import beta_tool
from dotenv import load_dotenv

load_dotenv()
MODEL = "claude-sonnet-4-6"
client = anthropic.Anthropic()

@beta_tool
def get_next_ticket() -> dict:
    """Retrieve the next unprocessed support ticket from the queue."""
    ...

# The other six functions are defined with @beta_tool in the same way.
tools = [
    get_next_ticket,
    classify_ticket,
    search_knowledge_base,
    set_priority,
    route_to_team,
    draft_response,
    mark_complete,
]
```

The `MODEL` constant matches the recipe, which uses `claude-sonnet-4-6`.